# What Docker Compose picks up from your shell during an upgrade

The terminal where you run Compose commands affects an upgrade of self-hosted Claude Managed Agents. Some variables have to be absent, and others have to be present.

## Variables to clear

Compose hands three variables from the terminal to your server, and the server uses their values for model calls. Remove them first:

```bash
unset ANTHROPIC_BASE_URL ANTHROPIC_API_KEY ANTHROPIC_AUTH_TOKEN
```

## Variables to export

These apply only to customized stacks.

- `COMPOSE_FILE` is for stacks with extra Compose files. It has to list every file, including `docker-compose.yml` and any `docker-compose.override.yml`.
- `COMPOSE_PROJECT_NAME` is for stacks with a custom project name.

A stack with an egress file and a project named `agents-prod` (an example name) would run:

```bash
export COMPOSE_FILE=docker-compose.yml:docker-compose.egress.yml
export COMPOSE_PROJECT_NAME=agents-prod
```

## Files of your own

Teams that wrote their own Compose files or mount their own files have one more task when the old release is 0.15.0 or earlier. They must update the earlier Compose paths, or the new stack doesn't find those files.

## The command that stops sandboxes

After sessions have finished and idle sandboxes have had time to save their memory store files, go to the old Compose directory in the prepared terminal and stop the sandboxes. With the egress gateway, the command is:

```bash
docker compose stop sandbox cma-egress
```

Without the gateway, it's `docker compose stop sandbox`. Nothing else stops yet, since the database backup that follows needs the stack's database running.